Research, planning, follow-ups, and customer-facing work can all draw on customer records, and those records may be scattered through a customer relationship management (CRM) system. One Claude marketplace listing says that it addresses this by converting scattered CRM data into context that is usable for those four kinds of work. That listing is item, whose stated role is to search, analyze, and act on CRM data from Claude.